**Self-test: the Files API preview on self-hosted Claude Managed Agents**

Cover the answers and try each question first.

**1. A script lists files on a self-hosted server and gets a `400`. It uploads nothing. What is a likely omission?**
The `self-hosted-files-2026-12-09` beta. The server returns `400` for any request that uploads, lists, reads, downloads or uses a file without it. Apart from that beta, uploading works as it does on the hosted service.

**2. With the `ant` CLI, which betas does a session command that involves files need?**
Two, each given with `--beta`: `self-hosted-files-2026-12-09` and `managed-agents-2026-04-01`.

**3. A turn ended, and no `session.files_synced` event has appeared after several minutes. Must something be broken?**
No. The server sends that event when it finishes copying a turn's outputs (the files that the agent writes under `/mnt/session/outputs`), and a turn that changed no outputs produces no event. This is why a wait needs a time limit, such as 5 minutes.

**4. Is `session.files_synced` a stable part of the API?**
File events like this one are in preview and subject to change. They require `self-hosted-files-2026-12-09` in the `anthropic-beta` header.

**5. Where do you learn that the server failed to store an output?**
In the session's events. List those of type `session.error`, sending both `managed-agents-2026-04-01` and `self-hosted-files-2026-12-09`.

**6. On Kubernetes, which two sandbox values relate to file copying?**
`sandbox.files.enabled`, set to `true` in each environment's sandbox values file, and `sandbox.workspace.size`, set high enough for a session's attached files, outputs and working directory.